# Support reply: "My Claude Sonnet 5 agent fails on Claude Sonnet 5.5"

Thanks for the logs. Your agent sends `thinking: {type: "disabled"}`, forces a tool call, and names Claude Opus 4.8 as its advisor. Each of these collides with one of the five breaking changes that came with Claude Sonnet 5.5:

1. `thinking: {type: "disabled"}` returns a 400.
2. A forced `tool_choice`, which obliges the model to call a tool, returns a 400.
3. Thinking blocks, the reasoning parts of a response, are tied to the model and the conversation.
4. Computer use on the Claude API and Google Cloud needs the `computer_toolset_20260801` toolset.
5. The advisor tool, through which your model consults a second model, rejects Claude Opus 4.8, Claude Opus 4.7 and Claude Sonnet 5 as advisors.

To keep thinking off on Sonnet 5.5, send `thinking: {type: "between_tools"}` and hold effort at `high` or below. That setting has a short life if you plan another upgrade: Claude Sonnet 5.6 can't turn thinking off and answers `between_tools` with a 400.

If you leave both settings out, Sonnet 5.5 runs adaptive thinking at effort `high`. Its effort levels were recalibrated from Sonnet 5, so re-run your evaluations for any level that you set. Sonnet 5.6 starts from `medium` instead.

You also asked about billing. Sonnet 5, Sonnet 5.5 (the previous Sonnet, still served) and Sonnet 5.6 (the current one) each charge $2 per million input tokens (MTok) and $10 per million output tokens, and each has a 1M context window and 128K max output. The only price that Sonnet 5.5 changed is cache reads, which cost $0.10 per MTok there and on Sonnet 5.6.